**Choosing the user profile organization when you also serve customers on the Claude API**

User profiles for Amazon Bedrock, Claude Models on Google Cloud (Google managed), and Microsoft Foundry belong in one specific place if you also serve end customers on the Claude API: the organization that serves those customers there. Create every profile in it. Don't set up a new organization for each platform, and don't use a separate organization that you keep for your own usage. Each end customer then has one user profile and one ID across the Claude API and these three platforms.